# Risk register: enabling EFS across existing workspaces with the Admin API

**Scope.** A company that offers Enterprise Frontier Safeguards (EFS) to its customers plans to enable it on existing workspaces in the organization that carries customers' traffic.

**Risk 1: an ineligible workspace is on the list.**
EFS can't be turned on for the Default Workspace, nor for a workspace on Legacy zero data retention (Legacy ZDR).
*Mitigation:* Remove both from the list, and create a new workspace in place of each Legacy ZDR one. Set aside workspaces linked to one customer, which follow the rules for linked workspaces. The rest are eligible.

**Risk 2: the enabling request is split up or names two buckets.**
*Mitigation:* Use one Admin API request that both attaches the bucket and turns off Human Review. Put the same bucket in `safeguards_storage` and in `transcripts_storage`. Java and PHP code writes these as `safeguardsStorage` and `transcriptsStorage`, while C# and Go code writes `SafeguardsStorage` and `TranscriptsStorage`.

**Risk 3: the team plans from the wrong Access Transparency rules.**
Access Transparency is a Compliance API record of access to your data by Anthropic personnel, for everything it covers. For companies offering EFS, workspace-level rules override the general rules where the two disagree.
*Mitigation:* Plan from the workspace-level rules on Claude Platform, Claude Platform on AWS, and Claude Models on Google Cloud (Anthropic managed) alike.

**Risk 4: a lasting hole in the record.**
Turning on EFS turns on Access Transparency. When the workspace already carries traffic, requests sent soon after that moment can stay uncovered for the whole time they're kept.
*Mitigation:* Move that traffic to a new workspace, which avoids the lasting gap.